**People keep telling me I need an "eval dataset" for my Claude prompt. What's actually in one, and what happens to it?**

An evaluation dataset is a collection of input examples, called test cases, that you feed into your prompt. Each test case is combined with the prompt and sent to Claude, and the responses show how well the prompt performs across different scenarios. The Claude Academy course "Claude with Amazon Bedrock" gives a concrete case. Its prompt template is "Please provide a solution to the following task: {task}", and one test case is "Create a Python function to extract the AWS account ID from an ARN". The test case takes the place of `{task}`, Claude receives the combined text, and the same happens for every other test case in the dataset.